Lucas runs an agent that executes shell commands, and his error handler tells a command that ran too long from one that was cancelled by searching the error message for keywords. The check is brittle, and he wants something his TypeScript code can test reliably.

Version 0.116.0 of the Anthropic TypeScript SDK, released on 2026-08-07, addressed this. It made the bash tool's timeout errors and abort errors matchable by class, so a handler can check the error's class instead of its text. Upgrading to 0.116.0 or later lets him drop the keyword search.

The release also covered four API additions that may matter to an agent builder: support for session budgets, the advisor tool, pinned inference location, and skills auto-loading from GitHub.